**"not_org_member", "email_missing" and "email_unsupported"**

These three strings are `error_subtype` reason codes on the Claude Compliance API activity `mcp_server_managed_auth_token_exchanged` (`GET /v1/compliance/activities`). They explain a refused identity assertion under Claude-issued auth, the mode of enterprise managed authorization (auto-connect) in which Claude issues the assertion for an MCP server. Each concerns the user:

- "not_org_member": the user's membership in the organization could not be confirmed.
- "email_missing": the user's account has no email address.
- "email_unsupported": the user's email address has a non-ASCII character.

More values may be added, and an unrecognized one is treated as a generic failure.